**Tracing a worker's calls to the right permission**

A 3D-printing service executes its agent's jobs on its own machines. A process there asks for jobs, confirms them, reports that it is alive, and halts them. The developer assumed that these calls count as editing the environment.

On Claude Models on Google Cloud (Anthropic managed), that process is a self-hosted sandbox worker, and its queue actions use the Google Cloud IAM permission `environments.processWork`, which is separate from `environments.update`. It authorizes polling, updating, acknowledging, sending heartbeats for and stopping work items:

```
GET  /v1/environments/{environment_id}/work/poll
POST /v1/environments/{environment_id}/work/{work_id}
POST /v1/environments/{environment_id}/work/{work_id}/ack
POST /v1/environments/{environment_id}/work/{work_id}/heartbeat
POST /v1/environments/{environment_id}/work/{work_id}/stop
```

Only `roles/claude.user` and `roles/claude.admin` hold it, so a worker with `roles/claude.viewer` gets HTTP 403 on all five routes. Running a session takes further permissions, such as `sessions.get` and `sessions.update`, which those two roles also include.